**Custom tools by platform and API**

Custom tools, which developers define for Claude to call, are available on every Claude model. API coverage depends on the platform. The Claude API, Amazon Bedrock, Claude Platform on AWS, and Claude Models on Google Cloud (Anthropic managed) offer them through both the Messages API and Managed Agents. Amazon Bedrock (bedrock-runtime), Claude Models on Google Cloud (Google managed), and Microsoft Foundry list them for the Messages API only.